Marek is building a travel planner that streams replies from the Claude API and lets Claude call a flight lookup function. His client tries to parse each incoming chunk as JSON, and it keeps crashing on strings that stop halfway through.

Those fragments are expected. Streamed tool use content blocks, the parts of a reply in which Claude supplies input for a tool, arrive as partial JSON strings inside `content_block_delta` events. The evaluation set of the Claude Cookbook's Retrieval Augmented Generation guide (July 2, 2024) records the correct handling:

1. Accumulate the partial JSON string from each `content_block_delta` event.
2. Wait until a `content_block_stop` event is received.
3. Parse the complete JSON at that point, using Pydantic or the SDK helpers.

Marek moves his parsing step out of the per-chunk handler and runs it once the `content_block_stop` event has arrived.